**Q: I'm new to analytics reporting. Can the HireOtto plugin for Claude tell me what changed in GA4 between two periods and help me work out why?**

That job belongs to `ga4-performance-review`, one of the nine skills in the HireOtto Marketing Skills plugin. It looks at website and marketing performance in GA4 across periods that are comparable with each other. From that comparison it picks out changes in acquisition and in conversions. It also covers the "why" part of your question, because it investigates the meaningful drivers behind performance, using native batch reporting to do so. The plugin includes a connector for GA4 named Hireotto Ga4, which connects to ga4.hireotto.com.